**What do I gain by running agents side by side instead of one after another?**

Two things, according to Anthropic's "Building Effective AI Agents" guide: a shorter overall runtime and comprehensive coverage of the problem space. When all the agents work in parallel instead of in sequence, none of them waits on an earlier stage, and their different insights or approaches to the same problem cover more of it. The guide adds that each agent can independently produce results within the workload. Its examples of such results are invoking tools and updating different data stores.